**Q: I assume that running Anthropic's Daily brief quickstart means keeping a small server up with a timer that wakes the agent each morning. Is that right?**

No. The Daily brief quickstart in anthropics/claude-quickstarts runs on Claude Managed Agents as a scheduled deployment, so there is no server for you to keep alive. Its agent, sandbox, schedule, memory, spending cap and credential vault are defined in six files, and those files are applied with the `ant apply` command of the `ant` CLI. They sit under `agents/daily-brief/`: `agent.md` holds the model, tools and run steps, `deployment.md` holds the schedule and budget, `environment.yaml` holds the sandbox's network allowlist, the `memory_store_*.yaml` files define your preferences store and the agent's state store, and `vault.yaml` defines the vault.